"Why has the assistant forgotten its instructions?" asks the product owner of a camping-gear rental app. The Python code fills every optional setting with `None` when the customer changes nothing, on the theory that `None` means "leave as is".

For a Claude Managed Agents session created with `agent_with_overrides`, the per-session override form of the `agent` parameter, absent and `null` are different instructions. An omitted field is inherited from the referenced agent version. A field sent as `null`, or `[]` for a list field, makes the session run with it cleared. Sending `"system": None` therefore removed the system prompt. The code should add a key only when a change is intended.

Clearing works without exception only for `system` and `skills`. `model: null` returns 400 `agent_model_required`. Clearing `tools` returns 400 while effective `skills` is non-empty, and clearing `mcp_servers` returns 400 while effective `tools` still has an `mcp_toolset` referencing one of the agent's servers.